**Briefing: why enterprise agent projects stall**

"Don't let infrastructure slow down your agent build" is a Claude Platform article written by Alexander Bricken and dated December 14, 2026. It belongs to Notes from the Field, a series in which Anthropic's forward deployed engineers and technical deployment leads share best practices from real customer deployments.

*Central claim.* Enterprise agent projects are rarely delayed because the agent is too hard to build. More often they are blocked on data, access and infrastructure.

*Evidence from deployments.* Anthropic asked 15 of its forward deployed engineers about their recent deployments. Fourteen said the infrastructure the agent needed wasn't in place when work began. Data access took about five months on one project, and production MCP servers, which an agent calls to reach a company's systems, took about two months on another.

*Evidence from API usage.* Earlier in 2026, Anthropic analyzed nearly a million tool calls made by agents on its public API. Almost half were for software engineering. Finance, sales and customer service each made up only a few percent.

*Anthropic's interpretation.* The article offers a partial explanation for that imbalance. Software teams already have what an agent needs: code the agent can read, a place for it to run, and tests that show whether the work is right. Most teams in an enterprise don't start with these three things. Anthropic presents this as part of the reason, not the whole of it.